**Briefing for admins: growth and controls in the Sana from Workday connector**

*Subject.* Sana from Workday is a connector, listed in the Claude marketplace, that links Claude to Sana and lets enabled agents complete supported actions in Workday.

*Current position.* The listing says HR and finance self-service are available today through the connector. What an organization actually receives depends on its entitlements and configuration.

*Direction.* According to the listing, the connector is built to support broader agent capabilities over time. More specialized work and multi-step work are the two kinds it names as part of that expansion.

*How new agents arrive.* As Workday adds agents, admins can make them available in Claude through the connector already in place. Two parties have a role in this: Workday adds the agent, and the admin makes it available in Claude. The route is the existing Sana from Workday connector.

*What governs requests.* The listing states that each request follows four things already configured in Workday:

- roles
- permissions
- approval chains
- audit controls

The claim is made for each request through the connector, and it refers to the settings that exist in Workday. An admin who wants to know what a request from Claude will follow can look to the organization's current Workday roles, permissions, approval chains and audit controls.